**Q: What are the layers of the "AI stack" in vendor-ai-review?**

The `vendor-ai-review` skill in Anthropic's claude-for-legal repository tells Claude to map five layers of an AI deployment before reviewing any terms:

1. **End-user SaaS application:** the tool your organization signs up for.
2. **API gateway or orchestration layer:** for example Azure OpenAI Service, AWS Bedrock, Google Vertex or LangChain-hosted. The skill calls it "often invisible," but notes that it always has its own terms.
3. **Model provider:** the company behind the LLM, such as Anthropic, OpenAI, Google or Meta.
4. **Hosted knowledge base or RAG source:** the data the model reads from, such as a vector database, a third-party data corpus or a retrieval service.
5. **Additional subprocessors:** analytics, logging and fine-tuning partners.